A startup's general counsel had no slides for two agenda items at a compensation committee meeting; he only listed the topics. He fears that gaps in the draft will slip past him and reach the directors looking finished.

The board-minutes skill in Anthropic's corporate-legal plugin tells Claude to flag any section whose content is a placeholder and needs the attorney's input before the minutes are accurate. A placeholder is stand-in text marking content that is still missing. When no materials exist for a discussion, the skill has Claude insert this marker:

```
[PLACEHOLDER — summarize discussion here]
```

The skill's instruction is "Do not fabricate discussion content," so a gap stays marked until someone who knows what happened fills it. He goes to each flagged section and supplies the summary. The flags count as work product and carry the plugin's work-product header.